Expect to write custom worker code when hosting your own sandbox for Claude Models on Google Cloud (Anthropic managed). The two ready-made routes, the worker helpers in the SDKs and `ant beta:worker`, are both unsupported there. What remains is a worker of your own that calls the Environments Work endpoints. The feature that this worker serves is self-hosted sandboxes, which has beta status on the platform.